**Q: I fetched a Claude Tag Bundle and there's nothing about its repos or Plugins in the response. Did I configure it wrong?**

The response is behaving as designed. Get Bundle (`GET /v1/organizations/claude_tag/bundles/{bundle_id}`, in the Claude API's beta organization API) does not return what the Bundle grants. A Bundle is a named set of access for Claude in a Slack channel or workspace, and its contents are read through separate endpoints:

- Get Bundle Plugins returns its Plugins.
- Get Bundle Repositories returns its repositories.
- List Bundle Credentials returns its credentials, without any secret.
- List Bundle Domains returns its domains.

Call Get Bundle Repositories and Get Bundle Plugins to see the parts you were looking for.